"We have logged hours from the last time we ran this part, so why model it again?" a production controller asks. The part has no routing, but its recorded times are on file.

Under the rfq-to-quote skill in the Claude for Manufacturing plugin, recorded actuals do not let a line skip step 7, the design step that builds an internal model of the part for estimating. A current-revision routing skips it; actuals do not. The skill places actuals at rung 2 and treats the model as the cross-check that tells the estimator whether those recorded times are believable. It also addresses actuals marked `probable_standard` directly: they are not believable enough to skip the model. So the controller's line still goes through step 7, and the estimator has the model to judge the logged hours against.